An organization whose members log in at `app.eu.amplitude.com` has its Amplitude data hosted in the EU data center. For Claude Tag's Amplitude connector, such an organization should take the API key route, which uses a project API key and a secret key and works with US or EU hosting. The other route doesn't fit EU-hosted data, because the MCP server it reaches serves Amplitude's US data center. That US-only route is labeled **Sign in to Amplitude as Claude**.